**Q: Does every Claude agent need a task budget and an elapsed-time clock?**

No. Both are signals that the model paces itself to: a task budget is one token allowance shared by every request in an agent loop on the Claude API, and a clock is the elapsed time added to the newest user message. When tasks are short and take few calls, the model has little to pace, so these add little.

The agent in the Claude Cookbook's Latency Optimization guide (November 2, 2026), tested on Opus 5.5, Sonnet 5.5 and Haiku 5.5, skipped both for that reason. It kept a timeout, a turn cap on model calls, `max_tokens`, and a last-call message, which tells the model that its next call is its last so it records its best answer.